"Your First Week with Claude" is a personalized guide that attendees take away from Anthropic's Virtual Claude Workshop. It is already saved by the time they leave, and Anthropic describes it as ready to open on Monday morning. Its purpose is to send people off with a plan instead of a pile of notes.